A deal team working through a data room can get a table in which each document has its own row and each cell carries a citation. In Claude for Legal that output comes from `/corporate-legal:tabular-review`, the Tabular Diligence Review agent. Pulling issues out of virtual data room (VDR) documents, following the team's house categories and materiality thresholds, is done by `/corporate-legal:diligence-issue-extraction`, the Issue Extractor agent. Anthropic places both in the `corporate-legal` plugin, and their results speed up a lawyer's review without replacing it.